Two thresholds, 40% and 0.75x, serve as benchmarks for SaaS companies considered as private equity targets. A company clears the first when its growth rate and EBITDA margin add up to more than 40%. It clears the second when net new annual recurring revenue (ARR), divided by sales and marketing spend from the prior period, comes out above 0.75x. They are the SaaS Rule of 40 and the SaaS Magic Number, as stated in `unit-economics`, a skill in the private-equity plugin of Anthropic's anthropics/financial-services repository.